**Briefing: Code-Level Risks in Zoom's React Native Meeting SDK Wrapper**

*Where the findings come from.* Zoom's partner-built plugin for Claude, kept in the anthropics/knowledge-work-plugins repository on GitHub, has a Meeting SDK skill whose React Native troubleshooting folder holds "Deprecated and Contradictions Notes." The file lists inconsistencies that were observed by analyzing the wrapper's package and source artifacts. Three items describe how the code behaves, and two of those concern the Android bridge, the wrapper's Android-side code.

*Language handling on Android.* The notes describe the Android bridge as fragile. Its `updateMeetingSetting` method reads the language setting with this call:

```
config.getString("language")
```

The value is then split without robust null checks beforehand. A missing or invalid language can therefore cause a crash or throw an exception.

*Events on Android.* Emitter plumbing, the mechanism for emitting events, is present in the Android bridge, but the set of supported events is empty. According to the notes, developers should not assume that the wrapper matches native event coverage unless they add a custom extension.

*Passwords when joining.* The example app's interface and its logic disagree. The UI shows the prompt "Password Optional," yet the example code blocks the join when the password field is empty. The wrapper's own type does allow `password` to be optional, and the notes state that what happens at runtime depends on the meeting's configuration.